**I've got a pile of recordings and want a highlight reel of certain moments. Can Claude find them and stitch them together with VideoDB, or would I have to cut them myself?**

You don't have to cut them yourself. The VideoDB connector for Claude searches videos and searchable libraries by what is said or by what is shown, cuts out the segments that match, and combines them. The combined result can be a highlight reel, a montage or a compilation. Because the search covers spoken content as well as visuals, you can describe either a topic someone discusses or something visible in the frame.